**Keeping transcripts when retiring a Claude Tag channel with Terraform**

We're shutting down a project's Slack channel in Claude Tag and want a few of Claude's conversations for the retrospective. When do I grab them, and how do I tell which are ours?

**Answer:** Export the transcripts you must keep before you destroy the `anthropic_beta_claude_tag_slack_channel` resource. In the two-apply removal, that means before you delete the resource block and run the second `terraform apply`. Removal deletes the channel's sessions, memory, settings, and other Claude Tag data, and it can't be undone.

Transcripts name the channel by its agent ID, so use that ID to match them to your channel. The Claude Tag API that Terraform calls is in beta and restricted to Claude Enterprise organizations.